**The `ant` CLI for session inspection**

The `ant` CLI is the usual tool for inspecting Claude Managed Agents sessions, since these calls are typically made from a terminal rather than from application code.

```sh
ant beta:sessions list --transform '{id,title,status,created_at}' --format jsonl
ant beta:sessions retrieve --session-id "$SID"
ant beta:sessions:events stream --session-id "$SID" --format yaml
```

The first command lists sessions, and that list is paginated. The second fetches one session by its ID, stored here in `SID`. The third shows that session's events live.